**In my experience, shipping more code means more things break. Didn't incidents go up at Salesforce once developers were merging so much more with Claude Code?**

They went down, according to Anthropic's Salesforce case study, originally published Oct 26 2026. The study reported that quality rose alongside productivity in Salesforce engineering: incidents fell 5% even as pull request volume climbed. For scale, the same study said pull requests merged per developer rose 79% over the preceding year, with Claude Code serving as the primary AI agent across engineering. The 5% drop in incidents is the figure that the study offers for its statement about quality.